**NDA triage in the Commercial Counsel plugin**

NDA triage, a workflow of the Commercial Counsel plugin (`commercial-legal`) in Anthropic's claude-for-legal repository, is built for self-serve use by non-lawyers. The nda-review skill rates a non-disclosure agreement GREEN, YELLOW or RED. A GREEN result means "route to signature." The plugin's README states one firm limit on the feature: the triage does not negotiate.